**Blocking or answering requests ahead of Anthropic's check**

An operator of Claude Code's self-hosted Agent Proxy who wants custom logic to refuse or reply to requests before Anthropic's check writes a request hook. Separate files per host aren't the pattern: rules for every host share one executable, and the code branches on the host of each request. That executable is optional, must be called `request`, and may be a program or a script, provided the proxy's machine has the script's interpreter. The proxy finds it in the folder named by `SELF_HOSTED_AGENT_PROXY_HOOKS_DIR`.